**Q: What goes in `oauth_app_id` when unlinking through the Claude API, and where does the customer's ID go?**

`oauth_app_id` carries your app's client ID in the JSON body. The customer is identified by their user profile ID in the URL path. In this cURL call, `ANTHROPIC_AUTH_TOKEN` holds your operator service account's access token:

```bash
curl https://api.anthropic.com/v1/user_profiles/uprof_01HV9Z/unlink \
  -H "authorization: Bearer $ANTHROPIC_AUTH_TOKEN" \
  -H "anthropic-version: 2026-10-21" \
  -H "anthropic-beta: user-profiles-search-2026-08-30" \
  -H "content-type: application/json" \
  -d '{"oauth_app_id": "clid_01ABcDeFgHiJkLmNoPqRsTuV"}'
```

The request ends every Linked billing connection your app has on that profile. Keep the `anthropic-beta` header, since the endpoint needs it. Linked billing is part of Claude Platform OAuth, a Beta Service whose endpoints and parameters can change and that might not suit production use.